# Decision Guide: Can design-space-explore Run for This Team?

The `design-space-explore` skill in Anthropic's Claude for Manufacturing plugin generates batches of variants from an existing CAD model. Four questions settle whether it can be used.

**1. Which CAD tool does the team use?** The skill works only with Autodesk Fusion on the desktop. It has no cloud path and no fallback CAD backend. According to the skill, no connector currently reaches SolidWorks, Creo, NX or Inventor, so a customer on any of those has no path to it, and the skill says to state that plainly. It keeps a CAD-adapter layer anyway, so that a connector appearing later can drop in without a redesign.

**2. Is the document open in the desktop app?** With Fusion closed, or with a customer on Fusion's web client, the connector cannot work at all, because no server-side fetch path exists. The skill then reports that it cannot generate variants and names the requirement: Fusion desktop with the document open.

**3. Is the base model properly parametric?** A parametric model is built from driving dimensions, so changing one regenerates the geometry. The skill names a model that is not properly parametric as its most likely real-world blocker, to be detected and reported before anything is generated.

**4. Does the model have external references or in-context relationships?** Variant generation can break them, so the skill warns the engineer before generating.

**When Fusion is unavailable.** The plugin's `trade-study-report` skill, which normally consumes the variant manifest (the per-variant record that `design-space-explore` produces), is unaffected. An engineer can write that manifest by hand with no CAD backend at all.